An inventory assistant for a hardware store suddenly receives HTTP 400 on requests that worked yesterday. The developer combs through the payload for a malformed field, but nothing in the code has changed.

On Claude Platform on AWS, a 400 can also come from a spend limit that the organization set for itself. An Admin can set monthly limits for the organization or for a workspace, and when usage reaches one, requests fail with HTTP 400. The usage tier's own monthly spend cap behaves differently and returns HTTP 429.

The failures continue until 00:00 UTC on the first day of the next month, unless someone raises or removes the limit. The developer finds that a colleague limited this workspace. An Admin opens `platform.claude.com/spending/spend-limits`, selects the workspace under **Workspace limits**, and clicks **Adjust limit** next to **Monthly spend limit**.